A supervising attorney reading a student's draft sees two different kinds of bracketed warning and asks whether they mean the same thing. In the Claude for Law School Clinics plugin they do not. `[UNCERTAIN: specific reason]` means the skill is genuinely unsure of the call, for instance because of a minority rule, a debatable issue, or a jurisdiction the skill does not know well. It appears in the memo, intake, status and draft skills. `[VERIFY: claim — check source]` marks a claim stated as likely but not yet verified, such as a citation, a local rule format or a rule statement. The student must confirm it before relying on it. That marker is used heavily in research-start, draft, status and memo. The first signals doubt about a judgment; the second signals an unchecked claim.